**SDK syntax for a `null` fallback `speed`: Python, TypeScript, Ruby, Go**

Each Claude SDK spells a `null` `speed` its own way on a fallback entry, the item naming a model that takes over a refused request. Python uses `None`, TypeScript uses `null`, Ruby uses `nil`, and Go passes `nil` through `ExtraFields`. In server-side fallback, `null` means standard speed with the `server-side-fallback-2026-07-01` beta and counts as not set with `server-side-fallback-2026-06-01`.

```python
{"model": model, "speed": None}
```

```typescript
{ model, speed: null }
```

```ruby
{model: model, speed: nil}
```

```go
ExtraFields: map[string]any{"speed": nil}
```